Watching how an agent behaves and evaluating it can both start from the OpenTelemetry traces that the Claude API and the Anthropic SDK produce for requests, tool uses and Managed Agents sessions. Anthropic's partner options for this work include a platform to build, observe, evaluate and optimize agents, which is Amazon CloudWatch Omni, and a platform to observe, evaluate and secure agents, which is Splunk. Any other platform that accepts OTLP (OpenTelemetry Protocol) can receive the traces too.